**How much effort does a delegated subtask get?**

Delegated work is not downgraded in Anthropic's Python example of an orchestration mode, a session switch for multiagent fan-out on the Claude API. Every subtask that the model passes to the `Workflow` tool runs at the effort of the conversation that spawned it, `xhigh` on `claude-opus-5-6`. The worker can run shell commands through bash, which has no sandbox in this example, and it hands back results through `report_findings`. Many such conversations can come from one request, which multiplies token usage. The nested loop that does this is `run_subagent`, and it sends `output_config={"effort": EFFORT}` with each call.